**Q: My understanding is that new versions of the Anthropic PHP SDK reach Packagist on their own when changes go through the release pipeline. Correct?**

That matches what the project says. According to CONTRIBUTING.md in anthropics/anthropic-sdk-php, changes made to the repository via the automated release PR pipeline should publish to Packagist automatically. Packagist is where the SDK is listed as the package `anthropic-ai/sdk`.

The condition matters: automatic publishing is tied to that pipeline. When changes aren't made through the automated pipeline, the guide says "you may want to make releases manually." A change to the Anthropic SDK for PHP that bypasses the release PR pipeline may therefore call for a manual release.